Priya writes scripts that run experiments on a data pipeline. Each experiment branches off an earlier conversation with Claude Code, Anthropic's terminal-based coding tool, and she wants to choose the identifier of every branch herself so that her script can keep track of which one is which.

Claude Code 2.0.73 added support for custom session IDs when forking sessions. Forking means branching a new session off an existing one. Three flags have to be combined: `--session-id` supplies the custom ID, `--fork-session` requests the fork, and either `--resume` or `--continue` picks up the earlier session. With `--continue`, the command looks like this:

```bash
claude --continue --fork-session --session-id <id>
```

Priya replaces `<id>` with the ID she wants. Using `--resume` in place of `--continue` is the other supported combination.